Dmitri is writing a server that exposes a museum's digitized collection to AI applications through the Model Context Protocol (MCP). He wants to hand out the catalog a portion at a time, but he is unsure who makes the first move. He wonders whether the client has to ask for batches before his server may split the list.

In MCP pagination (specification version 2026-07-28), the process starts with the server's response. The client sends an ordinary list request such as `resources/list`, and Dmitri's server replies with two things: the current page of results and an optional `nextCursor` field. The cursor is an opaque string marking a position in the result set, and it is included if more results exist. When his server reaches the last portion of the catalog, it leaves `nextCursor` out, which clients SHOULD read as the end of results.